**Could an organization with an Anthropic BAA get EFS by going through a cloud provider instead of Claude Platform?**

Currently, no. If you have a Business Associate Agreement (BAA) with Anthropic, Enterprise Frontier Safeguards (EFS), the beta Zero Data Retention offering, is not available to you on Amazon Bedrock or on Claude Models on Google Cloud (Google managed). Claude Platform has its own condition: accepting the terms there gives EFS access only to organizations that don't process protected health information (PHI), and a BAA does not change that. EFS is also not a HIPAA-eligible service and is not covered under a BAA, so PHI must never be sent to a workspace that uses it.